After enabling search in a Claude-based trivia fact-checker, a developer wants the eval report to say what this version tried and to flag a gain he doesn't yet trust. His first draft packed pass rates and averages into the round's summary. In the Claude API skill's hill-climbing workflow (`/claude-api hillclimb`), each variant (the baseline or one round's changed version) has a `summary.json` that serves as its header in the report. It holds no aggregate stats, since the report recomputes those from the per-case rows in `results.jsonl`. Every field is optional:

```json
{ "description": "Enable web_search tool",
  "target": "tools",
  "suspicious": "val lift not replicated on a second seed" }
```

`target` takes one of four values: `"system_prompt"`, `"skill"`, `"tools"` or `"code"`. He drops the averages and records his doubt in `suspicious`.